**Q: The /pipeline-review skill in Claude Cowork doesn't reflect how my team judges risk. Since it came with a plugin, I assume I'm stuck with it as is?**

You aren't. A plugin skill in Claude Cowork, including `/pipeline-review` from the Sales plugin, is a starting point. You can customize it with your own practices and expertise, or save the work you've done in a task as a skill of your own. A prompt like this covers either route:

```
Make what we've done in this task so far into a skill, or edit the /pipeline-review skill with my feedback.
```

After a few minutes of conversation, the skill runs with your standards from then on.